**`error`, `error_description` and `error_uri` after an issuer mismatch**

`error`, `error_description` and `error_uri` are the fields an authorization error response can carry. A Model Context Protocol (MCP) client may not use them unconditionally, because issuer validation covers error responses just as it covers successful ones. Under the MCP authorization specification, version 2026-07-28, if the response's `iss` parameter does not match the issuer that the client recorded before the redirect, the client MUST NOT act on these three fields and MUST NOT display them.